**Q: To keep auth simple, could Claude be the only way to log in to our product?**

Don't build it that way. With Sign in with Claude (beta), some people in Claude Enterprise organizations can't sign in with Claude, and that holds even for people who signed up that way earlier. Picture a customer who registered through the Claude option and later belongs to that group: with no second method, they have no way into their account. Give every account another way to log in, including accounts that were created through Claude. An earlier successful sign-up doesn't guarantee that the Claude option will keep working for that person.